**Marketing work that Claude can take on in Slack**

Marketers can ask `@Claude` in Slack to check the state of a lead, write a draft from a campaign thread or answer a policy question using the team's docs, and they can have a metrics digest posted weekly. Which tools an admin must link depends on the recipe. The digest uses BigQuery or Snowflake, and the other tools involved are HubSpot or Salesforce together with Google Drive, Notion or Confluence. This use case is titled "Claude Tag for marketing teams".